**Is a tool required to supply citable documents?**

The answer depends on the product. With the Claude Messages API, no tool is needed: retrieved passages, each with a `source` and `title`, can sit in the user's message next to the question. With Managed Agents, a tool result is the only place such passages are accepted, each one needs `citations.enabled` set to `true`, and `agent.message` events carry no citations. The tool-free route is called providing `search_result` blocks as top-level content.